A graduate student has cloned a sample agent and created a fresh Python environment. She wants one command that fetches the right libraries, and she would like to know which versions it will allow.

For the `agents` project in anthropics/claude-quickstarts, the install command is:

```bash
pip install "anthropic>=2.0.0,<3" "mcp>=2.0"
```

The command installs two packages with different constraints. The specifier `"anthropic>=2.0.0,<3"` pins the `anthropic` library to version 2.0.0 or later but below 3, so a 3.x release would not be chosen. The specifier `"mcp>=2.0"` asks for the `mcp` library at 2.0 or later and sets no upper limit.

She runs the line exactly as written, quotation marks included, and her environment then has both Python libraries that the `agents` project depends on.